A developer's lab-results endpoint rejects bad input with a plain text message, and the team consuming it asks for a structured error. The fhir-developer-skill in Anthropic's anthropics/healthcare repository shows a validation pattern for `POST /Observation` in both Python/FastAPI and TypeScript/Express. It returns status 422, content type `application/fhir+json` and an OperationOutcome body, FHIR's resource for reporting issues:

```python
def operation_outcome(severity: str, code: str, diagnostics: str):
    return {
        "resourceType": "OperationOutcome",
        "issue": [{"severity": severity, "code": code, "diagnostics": diagnostics}]
    }

@app.post("/Observation", status_code=201)
async def create_observation(data: dict):
    if not data.get("status"):
        return JSONResponse(status_code=422, content=operation_outcome(
            "error", "required", "Observation.status is required"
        ), media_type="application/fhir+json")

    if data["status"] not in VALID_OBS_STATUS:
        return JSONResponse(status_code=422, content=operation_outcome(
            "error", "value", f"Invalid status '{data['status']}'"
        ), media_type="application/fhir+json")
```

`VALID_OBS_STATUS` is the set of eight valid Observation statuses. Both failures use severity "error". The issue code tells them apart: "required" for a missing `status`, and "value" for a status outside the valid set.